**Q: I'm new to Claude in Outlook. I pressed Open on a draft it wrote and nothing opened. Does Anthropic get told why?**

Sometimes, in a limited form. In Claude for M365 in Outlook, a metric sent to Anthropic counts presses of Open on an email draft that Claude wrote. When Outlook doesn't open the draft, that metric can say which part the add-in counts as over Outlook's limits. There are four possibilities: the subject, the number of recipients, one recipient's name or address, or the draft's HTML.

The label comes from a fixed set of values, so it names the category that was over the limit. It appears only on the metric; usage events and diagnostic traces don't include it.